Owen tracks engineering spending for a startup whose developers sign in to Claude and use Claude Code with several plugins from outside vendors. He collects usage data through OpenTelemetry and wants to see which plugins appear in the cost figures.

Claude Code 2.1.348 put those names in the data. When the user is signed in to Claude, OpenTelemetry cost, token and API request data now names third-party plugins and their skills. The condition is being signed in to Claude, which Owen's developers are.

A team that prefers the data without those names can switch them off with one setting:

```
OTEL_LOG_TOOL_DETAILS=0
```

Setting `OTEL_LOG_TOOL_DETAILS=0` keeps the names of third-party plugins and their skills out. Owen wants the names, so he leaves that value unset.